Warp gives developers a place to run coding agents, including Claude Code and its own Warp Agent, either on a local machine or in the cloud. An agent can be started from any surface through a command-line interface (CLI), an API or an SDK. All of a user's agents are then managed together in one central control plane.